**I've spent years in private equity and I'm wondering whether any of the Claude service partners work with sponsors and the finance people at their portfolio companies.**

Accordion does. It is a financial consulting firm listed among the service partners on the Claude Marketplace, where it carries the Select tier label. Its listing names two groups it works with: private equity sponsors, and the finance teams of those sponsors' portfolio companies. The service partners page on claude.com presents the firms on it as certified experts for rolling Claude out across an organization.